Every morning Lena, a support lead at a bike manufacturer, copies messages out of the team's common warranty inbox and pastes them into Claude for a summary. She also can't get Claude to find an old supplier thread that was moved to her archive.

The Microsoft 365 connector for Claude removes the copying. With a work or school account, users can search shared mailboxes they've been granted delegate access to in Microsoft 365, whether that is full access or folder-level delegation. The access comes through the `Mail.Read.Shared` permission and is read-only, so Claude can search and read the warranty mailbox but not change it.

The missing thread has a separate cause. The connector's email search doesn't reach a user's separate Online Archive (In-Place Archive) mailbox, so messages stored there won't appear in Claude's results.